A hook that guards an action in Claude Code can itself break: it may fail to start, run past its timeout, or exit with a code that was not expected. To have any of those failures stop the action rather than let it proceed, Claude Code 2.1.295 introduced a setting for command and HTTP hooks. It is written as follows:

```
onFailure: "block"
```